**My company is on Claude Enterprise. Once a connector is added for the org, are we all using the admin's login? And does it have to be an Owner who adds it?**

Each person uses their own login. On Claude Team and Enterprise plans, adding a connector (an MCP server from the Connectors Directory) takes two steps: an Owner adds it for the organization, and members then connect with their own account.

As for who can add one, Enterprise has a second route. A member whose custom role includes managing the organization's libraries can add a connector too. That route is specific to Enterprise plans. On a Team plan, an Owner adds the connector.